**An unfilled settings form breaks agent creation**

A white-label chatbot builder lets customers type the sites their bot may search. When a customer leaves the box blank, the backend sends `[]`, and Claude Managed Agents (beta header `managed-agents-2026-04-01`) returns a 400 `invalid_request_error` including:

`allowed_domains: Empty list of domains is ambiguous. Provide at least one domain or null.`

Empty lists are rejected for both `allowed_domains` (the only hosts a web tool can reach) and `blocked_domains` (hosts it cannot reach), on `web_search` and `web_fetch` alike. To express "no restriction," omit the field or send `null`. This Python snippet omits it when the customer's `sites` list is empty:

```python
entry = {"name": "web_search"}
if sites:
    entry["allowed_domains"] = sites
```

The `entry` then goes into the agent toolset's `configs`.